Two traceable APIs or one: that count sorts the platforms serving Claude. Amazon Bedrock, Amazon Bedrock (bedrock-runtime), Claude Models on Google Cloud (Google managed), and Microsoft Foundry each list one, the Messages API. Two are listed by the Claude API, Claude Platform on AWS, and Claude Models on Google Cloud (Anthropic managed), which add Managed Agents to the Messages API. The feature split this way is OpenTelemetry tracing, which records requests as traces made of spans, one span per step such as a model request or tool use.